The IAM action `aws-external-anthropic:GetBatchInference` governs two reads on Claude Platform on AWS: the route for a batch's metadata and the route for its results. A statement that denies the action removes access to both at once.

```json
{
  "Effect": "Deny",
  "Action": "aws-external-anthropic:GetBatchInference",
  "Resource": "*"
}
```

A principal subject to this statement can fetch neither a batch's metadata nor the results that the batch produced.